**Is there one standard call that fetches OAuth tokens for any MCP server?**

*I'm connecting several MCP servers to Claude Managed Agents and hoped to write the token-acquisition step once. Which parts are mine and which are Anthropic's?*

Obtaining the initial access token and refresh token is your job, and the method depends on the MCP server, so check each server's documentation rather than expecting one procedure to cover them all.

Renewal is Anthropic's part. Store the tokens as an `mcp_oauth` credential in a vault, the Managed Agents credential store, with the refresh token in the `refresh` block. From then on Anthropic refreshes automatically through `refresh.token_endpoint`. That handoff depends on the block being there: a credential with only an access token works until it expires, and the agent then loses access.